**The primary thread**

The primary thread in Claude Managed Agents (beta) is the session-level event stream, and the agent that the session runs reports its activity there. It is not necessarily the only thread in a session. Additional threads are spawned at runtime when that agent delegates work, and a workflow run, the background execution of a program that runs many agents, also creates threads.